**An agent's tokens at $0.047 a task, after a one-time search**

Agent tokens alone, with the simulated user and the judge left out, cost $0.135 USD per tau2-bench retail task on Claude Opus 5 and $0.047 USD after a move to Claude Sonnet 5. Multiplied by 10,000 monthly conversations, the two rates give roughly $1,350 and $470 USD. Finding the cheaper setup wasn't free: evaluation runs took $179 USD and the search's own tokens another $228 USD. These figures, measured on earlier Claude models on September 6, 2026, belong to Anthropic's first search with `hillclimb`, a command of the Claude API skill.